A customer-managed key (CMEK) on Claude Platform is a key from your own key management service that encrypts a workspace's data. When it is revoked or disabled, Anthropic usually sends an email to the members of your organization who can manage encryption keys. The recipient is different on Claude Platform on AWS and on Claude Models on Google Cloud (Anthropic managed), where it is usually the person who completed setup. CMEK access comes through Enterprise Frontier Safeguards, which is in beta, or Enterprise Data Controls.